**Q: Quick check: the sample shipment API in Anthropic's Code Modernization Playbook still takes old-style CSV uploads and reports how many records worked?**

Right on both counts. The playbook's sample TypeScript REST API keeps backward compatibility through an authenticated batch upload endpoint, `/api/v2/shipments/batch`. When `req.body.format` is `'csv'`, it parses the uploaded file as legacy CSV; otherwise it parses the file as JSON. It creates the shipments with `Promise.allSettled` and returns HTTP 207 with `total`, `successful` and `failed` counts, based on whether each result was fulfilled or rejected.

```typescript
this.router.post('/api/v2/shipments/batch',
  this.authenticate,
  upload.single('file'),
  async (req: Request, res: Response) => {
    // Support legacy CSV format while providing modern API benefits
    const shipments = req.body.format === 'csv'
      ? await this.parseCSVFile(req.file)
      : JSON.parse(req.file.buffer.toString());

    const results = await Promise.allSettled(
      shipments.map(s => this.createShipment(s, req.partner))
    );

    res.status(207).json({
      total: results.length,
      successful: results.filter(r => r.status === 'fulfilled').length,
      failed: results.filter(r => r.status === 'rejected').length
    });
  }
);
```